**The browser toolset entry in a Messages API request**

The `browser_toolset_20260801` entry enables the browser use tool on the Claude API. It goes in the `tools` array without a `name`, and other tools may be listed beside it. Pair it with a user prompt that calls for working with webpages, and the loop can begin. In the Python SDK:

```python
client = anthropic.Anthropic()

response = client.messages.create(
    model="claude-opus-5-6",
    max_tokens=2048,
    tools=[{"type": "browser_toolset_20260801"}],
    messages=[
        {
            "role": "user",
            "content": "Open example.com/docs and tell me how to get started.",
        }
    ],
)
```

Your application then runs the browser calls that come back.